**I assumed Claude's channel settings were a Slack thing, so being logged in to Slack should be enough. Why can't I edit anything on the Configure page?**

The Configure page for Claude Tag, where you tailor Claude's behavior for one Slack channel, is hosted on claude.ai, not inside Slack. Your Slack login doesn't cover it, and editing requires that you sign in to your Claude organization. Check that first. If you are signed in and the page still won't accept changes, an admin may have restricted editing, which leaves the page read-only for members. You reach the page from the **Configure** link in the footer of a Claude reply in the channel, or by sending `@Claude !configure` there.